Separate processes talking over well-defined interfaces, through a subprocess or IPC, generally do not make a derivative work. Including headers or inline functions might, depending on how much is pulled in. With a dynamically linked shared library the works stay separable at runtime, which LGPL explicitly allows as a "work that uses the Library"; for GPL the question is contested, since the FSF says derivative and others disagree. Static linking, which merges works into one binary, strongly signals that copyleft triggers. Claude asks or determines which of these applies under the `oss-review` skill in the ip-legal plugin of Anthropic's claude-for-legal repository.